**Sharing Claude Code context with a team**

When several people use Claude Code on the same codebase, they can all benefit from one written description of the stack, commands and code style. The way to share it is to keep it in a Markdown file in the project's root directory and commit that file to version control, which is the recommended practice. This shared memory file is the project-level CLAUDE.md.